Pagination cursors and page tokens in Anthropic's Compliance API are opaque strings that mark a position in a list. Cursors arrive as `first_id` and `last_id`, and tokens arrive as `next_page`. A client has to send them back exactly as received. The internal format is not stable, so any code that parses them will break without notice.